**Q: Once the payroll entry is in the ledger, what does Claude check to make sure it's right?**

The payroll-prep skill in Anthropic's small-business plugin sets out a four-point reconciliation check for after posting, in its Books Sync reference:

1. Total debits equal total credits.
2. Net pay in the entry matches the actual bank debit from the payroll provider.
3. Job-allocated hours sum to total paid hours, minus whatever went unallocated (hours with no job assigned).
4. The period the entry lands in matches the pay date, not the period end.

The fourth point catches the month-end straddle, where a pay period closes in one month and the pay date falls in the next.